A managed-agent session may have no Office app open. For such sessions, a spreadsheet can be produced headless, as a .xlsx file written to disk, instead of by driving a live Excel workbook. Among the components included in the Statement Auditor plugin, which is listed in the Claude marketplace, the one intended for this case is xlsx-author.